**Seven heading steps for MCP Apps in Claude**

Headings from 12px to 36px are covered by the CSS custom properties that Claude's host client passes to MCP Apps, the interactive interfaces in its conversations. Line height tightens as size grows: 12px (xs), 14px (sm), and 16px (md) use 1.4; 20px (lg) and 24px (xl) use 1.25; 28px (2xl) uses 1.1; 36px (3xl) uses 1. Placing the step in `font-heading-<size>-size` or `font-heading-<size>-line-height` gives the token name.

```css
.card h2 {
  font-size: var(--font-heading-2xl-size);
  line-height: var(--font-heading-2xl-line-height);
}
```